**Q: How is a command-center page in Claude for Manufacturing supposed to end, and what happens when the dashboard doesn't publish?**

Every command-center page ends with one of two lines, not only the first page in a run. A Published line gives the dashboard's name and URL. An Offered line tells the user where to place the page, such as "save it over yesterday's," or where the last one lives. When a page should have been a live dashboard but was not, it also says "The dashboard was not updated: [reason]." That fallback never stalls the run, and it never offers to publish later. Because Chain 5 produces two pages, both of them end this way.